**The Compliance API switch in our Console won't move. Is it broken, and can a script check its state instead?**

It isn't broken. In a Claude Console organization that is linked under a parent and has accepted the Enterprise Frontier Safeguards (EFS) and Enterprise Data Controls terms, the **Compliance API** toggle on the Compliance page (`platform.claude.com/data-controls/compliance`) is locked on. Seeing it locked is one way to confirm that the Compliance API is active.

A script can confirm the same thing through the Admin API. Call the Get Compliance Settings endpoint with the Console Admin API key that you created after accepting the terms, then check the response: `state.type` is `enabled` when the Compliance API is on.